An admin who wants up-to-date results on Claude security settings gets them by loading one page, because the configuration is checked again on every load and the automatically checked controls match the current settings. For organizations with the Compliance API, those results are also readable through the API. The page that works this way is the security center in Claude Enterprise, which was in beta when Anthropic announced it on November 5, 2026.